A solo founder keeps one Claude Code session open from breakfast to evening, moving from a login bug to a pricing page to a database script. He assumes that staying in one place is the economical choice.

One long session costs more than the same work spread over a few short ones, because turn 40 is also re-reading the 39 turns before it. Lydia Hallie's article "Maximizing the value of your Claude Code sessions" advises `/clear` when starting something new, so one task's context is not carried into the next, and `/compact`, which replaces the conversation with a shorter one, when the earlier part of the same task is done.

If he will want a session back later, he should run `/rename` before `/clear`. When compacting, he can tell `/compact` what to keep, or add a "Compact instructions" section to `CLAUDE.md` if it is always the same thing.